**Claude API and OpenAI tool call representation, as contrasted in MCP SEP-1577**

The Claude API has two message roles, `"user"` and `"assistant"`, and passes tool activity through specially typed content parts: `tool_use` in assistant messages and `tool_result` in user messages. OpenAI's API has the roles `"system" | "user" | "assistant" | "tool"`, nests `tool_calls` inside assistant messages, and puts results in `"tool"` messages. This comparison comes from SEP-1577, the Model Context Protocol (MCP) proposal on sampling with tools (created 2025-09-30, Final, a historical record). An OpenAI result message looks like this:

```typescript
{
  role: "tool",
  content: '{"temperature": 20, "condition": "sunny"}',
  tool_call_id: "call_1",
}
```